Test user removal on a Linked billing app (Claude Platform OAuth, beta) ends connections as well as editing the list. Every connection to your app that the removed person approved is ended. This warning also applies to apps that customers already use: during a live app's change review, the ended connections can include one to a customer's organization.